**Decision guide: moving existing phone agents to ThunderPhone through Claude**

A team that already runs voice agents can use these questions to see what the ThunderPhone connector for Claude offers for a move. ThunderPhone is a voice AI platform for agents that answer and place real calls, and the answers reflect its marketplace listing.

**Where do the current agents live?** If they are on Vapi, Retell, ElevenLabs or Bland, the connector can import them. Those are the four import sources that ThunderPhone names.

**Does the team want to check behavior before real callers are involved?** The connector supports testing ahead of going live. It generates test scenarios, runs simulated calls against a draft agent, and reports results scenario by scenario.

**Is cost part of the decision?** Claude can check the balance and pricing through the connector, whose tools include `get_billing_summary`.

**Must the agents connect to other systems?** Webhooks and integrations can be managed from Claude. The related tools include `create_webhook_endpoint`, `create_integration` and `create_mcp_server`.

**What will Claude be able to reach?** According to ThunderPhone, users sign in with OAuth 2.1, an authorization standard, and access is scoped. Each tool works only within the organization that the user approves.

**What if a question remains open?** The connector can search the ThunderPhone docs, so the team can ask Claude to look the matter up there.